Where does the discount appear after a refused Claude request is retried on a different model? It shows as a shift between token counts in the retry's `usage`. If 100,000 tokens are credited, `cache_read_input_tokens` rises by 100,000 and `cache_creation_input_tokens` falls by 100,000, so those tokens are counted as reads and not as writes. This equal and opposite movement is how fallback credit, a beta feature of Claude Platform, is reflected in usage.